Tenants at a property management company received two copies of their monthly statements. The statement tool, which staff call through Claude, takes about three minutes, and someone had retried it after an error even though the first run had already sent part of the batch.

Behind a Claude Enterprise MCP tunnel, such retries are expected. A tool call can run for up to 240 seconds, and any call in progress can fail when the tunnel client's connections close. Those closures are routine and happen at any time of day. The member or Claude has to send a failed call again, and a longer call carries more risk of being cut off.

The developer should therefore make long-running tools on the MCP server safe to call more than once. Here, that means skipping tenants whose statement for that month was already sent.